An equity research initiation report, meaning a first-time coverage report on a company, needs a valuation behind it. Up to three methods supply one in Anthropic's financial-services repository on GitHub: a DCF (discounted cash flow), comparable companies and, only where they apply, precedent transactions. The detailed instructions for that work sit in the file `references/task3-valuation.md`. The step that loads this file is Task 3 (Valuation Analysis) of initiating-coverage, a skill in the repository's equity-research plugin.